**`group_by[]` on the per-user token usage report**

`group_by[]` breaks a user's row into several rows by dimension on `GET /v1/organizations/analytics/user_usage_report`, the legacy Claude API per-user token report for Claude Enterprise organizations. It takes the same values as the bucketed `/usage_report` endpoint: `claude_tag_category`, `claude_tag_user_id`, `context_window`, `inference_geo`, `model`, `product`, `rbac_group_id`, `slack_channel_id` and `speed`. Grouping by `claude_tag_user_id` cannot be combined with `group_by[]=rbac_group_id` or the `rbac_group_ids[]` filter.

```
GET /v1/organizations/analytics/user_usage_report?starting_at=2026-03-01T00:00:00Z&group_by[]=model&group_by[]=product
```